**The `system` message that re-adds `wait`**

This `system` message restores the async wait tool in a Claude Messages API conversation after a `tool_removal` block withdrew it:

```json
{
  "role": "system",
  "content": [
    {
      "type": "tool_addition",
      "tool": { "type": "tool_reference", "name": "wait" }
    }
  ]
}
```

Its place is the end of `messages`, following the last `user` message. Without a message thread, later requests must keep carrying it in `messages`. On a message thread, the block is sent in the continue request that delivers the tool result. The wait tool's entry must still be in `tools`.